**I heard that tools which execute shell commands fall outside zero data retention. True for the bash tool on Claude Platform?**

That isn't so for this tool. The bash tool, whose current version is `bash_20250124`, is eligible for zero data retention (ZDR). The eligibility has one condition: restrictions apply to Covered Models, so check whether the model you call belongs to that group.

The bash tool is also a client-side tool that runs in your own environment. Claude doesn't execute anything itself. It returns a `tool_use` block naming a command, and your application runs that command in a bash session it owns before sending the output back in a `tool_result` block.